**Which APIs can reach servers behind an MCP tunnel?**

*We run some workloads as plain message calls and others as hosted agents. I assumed tunnels to private MCP servers were an agents-only thing. Do I have to migrate everything?*

You don't need to migrate. On the Claude API, MCP tunnels (connections from a workspace to your private Model Context Protocol servers) work through two APIs:

| API | Status | Models |
| --- | --- | --- |
| Messages API | Research preview | All models |
| Claude Managed Agents | Research preview | All models |

Neither route is ahead of the other in status or model coverage. For Managed Agents, you attach the tunnel hostname to an agent in the Claude Console. For the Messages API, you pass the server's URL in the `mcp_servers` array. Either way, the tunnel must be active first.